**We have a monorepo with a root `.claude/approvals.yml` and more policy files in subdirectories. How does Claude Approvals decide whose rules govern a given file?**

It decides separately for each changed file. First it picks a policy file: the nearest enforcing one that covers the file and contains a rule with a `verdict` key that applies. A rule covers a file when it matches, is in `enforce` mode, and has a `verdict`; applying requires a match, `enforce` mode, and an `if` that is true or absent.

Next come the rules: the applying ones in that policy file, plus applying rules marked `nested: inherit` in policy files higher up. An applying `nested: bypass` rule with a `verdict` can remove some rules from that selection.

Each selected rule then contributes its own verdict, or that of its first true `override`. The pull request gets the strictest result across all changed files.